Claude Desktop's built-in browser normally checks the addresses of public sites against Anthropic's site safety list, but a site on the administrator's blocked list is refused earlier, and Anthropic never receives its address. Claude cannot open such a site, read it, or act on it, even if an entry among the allowed sites would match. A user can still view it. The blocked list in Claude Desktop on 3P (third-party deployments) is the key `builtinBrowserBlockedDomains`, an array of strings supported from version 2.2553.0.